A developer at an online furniture retailer wants to pull the organization's Claude event history into an internal monitoring board. Two credentials are already in the vault: the one the shopping assistant uses to call Claude, and one a colleague made for the analytics team. She plans to reuse either.

Neither works with the Compliance API. The Claude API key (`sk-ant-api03-...`), created on the Claude Console API keys page, is for calling Claude models through the Claude API. The Analytics API key is for the Claude Enterprise Analytics API, even though it comes from the same claude.ai API settings page as Compliance Access Keys.

The Compliance API's Activity Feed accepts two other key types: a Compliance Access Key (`sk-ant-api01-...`) from claude.ai, or a Console Admin API key (`sk-ant-admin01-...`) from the Claude Console. She requests the one matching her organization's product.